**If I swap `"default"` for my own list, will every refusal finally get a second try?**

Some might, but never all of them. In server-side fallback (beta, `server-side-fallback-2026-07-01`), a request with `fallbacks` set to `"default"` can stay refused because the refusal category might have no recommended model that you can access. Naming models yourself is worth trying in that case, provided the requested model has permitted fallback models:

```json
"fallbacks": [{"model": "<permitted fallback model ID>"}]
```

A list does nothing for excluded categories. Server-side fallback never retries certain refusal categories, whichever value you send in `fallbacks`. Read `stop_details` and `usage.iterations` first to learn which situation you are in.